**Q: Our team has written a few dozen Agent Skills, and I'm nervous that advertising all of them to the model will eat the context window. How expensive is it really?**

Expect roughly 50-100 tokens per skill. That is the cost of one entry in the skill catalog, the listing that the model sees at session start, which carries each skill's `name`, `description` and optionally the `location` of its `SKILL.md` file. At that size, the catalog stays compact even with dozens of skills installed.

The larger cost, the full `SKILL.md` body, is paid only when a skill is activated. An agent with 20 installed skills therefore loads full instructions only for the skills actually used in a given conversation.